**Domain-model round trips and the four kinds of drift**

A domain-model round trip converts Claude API messages into ORM objects or dataclasses, or runs them through a "normalize" pass, and later rebuilds the request from the result. Four things tend to drift on the way: interior whitespace, number formatting, key coercion, and string-versus-block shapes. On models with preserved thinking, such as Claude Fable 5.2 and Claude Mythos 5.2, thinking blocks are checked against the earlier conversation, so this drift can invalidate them. Saving the wire bytes and echoing them removes the risk.